**My generated schema says `definitions`, not `$defs`. Rename it?**

*An older tool produced it, and I'm about to send it to the Claude API for schema-conforming output.*

No rename is needed. Claude's structured outputs support `$ref`, `$defs` and `definitions`. Two uses return a 400 error, so scan the generated schema for them. The first is an external reference, for example `'$ref': 'http://...'`. The second is a recursive schema built with `$defs` or `definitions`, such as a definition that refers back to itself. Both restrictions apply to JSON outputs and to strict tool use (`strict: true` on tools). Keep in mind that Claude 5.5 and earlier models have some different rules and limits.